Seeing two or more `user_prompt` events with an identical `prompt.id` in Claude Code's OpenTelemetry export is expected. It happens when Claude Code picks up a queued prompt while a turn is still running, because that event takes the running turn's ID. Joining such events to others on `prompt.id` repeats the turn's rows, so join only `user_prompt` events that have no `delivery.mode` attribute. The extra events are marked by `delivery.mode` set to `mid_turn`, available in v2.1.324 or later.